**"Agent would be spawned with zero tools" in Claude Code**

This Claude Code error means a subagent wasn't launched. It appears when every entry in the subagent's `tools` list fails to match a usable tool. A subagent with no tools couldn't act, so Claude Code refuses to start it. The message names the agent and the failed entries, then suggests fixing the agent's `tools` frontmatter or passing a different `subagent_type`. Versions before v2.1.208 launched the subagent instead of refusing.

```text
Agent 'code-reviewer' would be spawned with zero tools — refusing. Its tools list resolved to nothing: unrecognized [Grpe]. Fix the agent's tools frontmatter or pass a different subagent_type.
```